Allowing outbound traffic to the Microsoft Foundry endpoint alone is not enough for Entra ID sign-in in Claude Desktop on 3P, because signing in also contacts `login.microsoftonline.com`. Administrators don't have to work out the hosts by hand: once `inferenceFoundryResource` and `inferenceFoundryTenantId` have values, both are listed automatically in the in-app configuration window, under **Egress**. For deployments that send requests through a gateway, the resource host in that list is replaced by the host of the gateway.